Pulse/Heartbeat, an animation concept in Anthropic's slack-gif-creator skill for Slack GIFs, scales an object's size rhythmically. The size stays between 0.8 and 1.2 of the object's base size, and a sine expression gives a smooth pulse, where `t` is the animation's progress:

```python
math.sin(t * frequency * 2 * math.pi)
```

The heartbeat variant adjusts that sine wave so that the object makes two quick pulses and then pauses.